**Q: I've wired resource reading into my MCP client and my command-line chat app. What's a quick way to check that it works end to end?**

Run your CLI application and mention a document, for example by typing "What's in the @report.pdf document?". Resources in the Model Context Protocol (MCP) are data that a server exposes for direct inclusion in prompts, and a working setup should do four things:

- Show the available resources in an autocomplete list.
- Let you select a resource.
- Fetch the resource's content automatically.
- Include that content in the prompt to Claude.

If all four steps happen, Claude receives the document's content directly in the prompt and needs no tool call to access it.